After a direct .deb installation of Claude Desktop on an x64 Ubuntu or Debian computer, QEMU and its supporting packages still have to be installed before Claude can execute commands locally through Claude Cowork. One command covers all three:

```
sudo apt install qemu-system-x86 ovmf virtiofsd
```

The x64 set is therefore `qemu-system-x86`, `ovmf` and `virtiofsd`. People who used the apt repository already have them, and the Linux app is in beta.